**Q: We've run tool-using agents for a while, and input tokens spike whenever a third-party API returns bulky data. Does the Claude API have anything aimed at that?**

Programmatic Tool Calling (PTC) targets this cost. Claude writes code that calls tools inside the Code Execution environment and strips irrelevant data before it reaches the model's context window, which helps with APIs you can't modify.

The Claude Cookbook's PTC tutorial (November 24, 2025, Python, `claude-sonnet-4-6`) shows the problem in its traditional tool-calling baseline. The request that produced eight `get_expenses` calls had 2,473 input tokens. After the eight raw results were sent back, the next request had 51,744. Each result can hold several hundred records, with metadata such as receipt URLs, approval chains and merchant details, and the baseline passed all of it to Claude unfiltered.